A Python developer at a recipe startup has an agent that turns blog posts into ingredient lists in JSON. His workaround was to glue every streamed piece into one string and treat that string as the finished list.

The Claude Agent SDK already delivers the checked version. When an application combines partial message streaming (`include_partial_messages=True`) with structured outputs, which produce typed JSON responses, the validated JSON is in the `structured_output` field of the final `ResultMessage`. The `input_json_delta` chunks that arrive earlier in the stream have not been validated, so his joined string has had no validation either.

With `options` already configured for streaming and structured output, he reads the field at the end:

```python
from claude_agent_sdk import query, ResultMessage

async def get_ingredients(prompt, options):
    async for message in query(prompt=prompt, options=options):
        if isinstance(message, ResultMessage):
            return message.structured_output
```